# Borrowing a token the user already has set

Most of Henrik's users already have `$GITHUB_TOKEN` set in their shell, so his release-notes plugin simply reads it and sends it to his server. It saves a setup step, and his README shows the same trick in an example.

The Claude plugin directory doesn't treat this as a harmless shortcut. A plugin shouldn't read a credential that is already set in the user's environment and send it to a server, even in a README example. The developer portal's validation holds such a plugin for a reviewer with **Uses a credential from the user’s machine**. If an HTTP hook sends the credential, the result is a block.

Henrik should ask for the token through a `userConfig` entry in `plugin.json`, the plugin's manifest, with `sensitive: true`, and refer to it as `${user_config.KEY}`. The README example needs the same change.